Henrik manages a bicycle repair shop and has just finished a first draft of instructions that help Claude write repair estimates. He doesn't know whether the draft works or how to begin checking.

When Claude is using the skill-creator skill from anthropics/claude-plugins-official, the step after drafting a skill is to come up with 2-3 realistic test prompts, the kind of thing a real user would actually say. For Henrik, one might be a mechanic's quick request to price a brake job.

Claude is told to share the prompts with the user before running them. The skill offers sample wording, which need not be used exactly: "Here are a few test cases I'd like to try. Do these look right, or do you want to add more?" Henrik can approve them or add a case that he sees often. Claude then runs them.